Private-offer discounts for Claude Platform on AWS begin at the offer's acceptance. Usage incurred before that point can't be discounted retroactively. For this reason, a customer who holds an existing Amazon Bedrock private offer should contact their Anthropic or AWS account representative before signing up, so that the discount covers the first request onward.